Aiko, a student building a virtual classroom in Unreal, wired her "Join" button straight to the Zoom call and added setup code wherever it seemed to fit. She now suspects the steps run in the wrong sequence.

The Meeting SDK Unreal preflight runbook, from the Zoom plugin in Anthropic's knowledge-work-plugins repository, gives a four-step lifecycle order to confirm:

1. Initialize the SDK and register event handlers.
2. Authenticate the SDK session/token.
3. Join or start the meeting or webinar with role-appropriate credentials.
4. Handle in-meeting events and network/media state updates.

Handler registration belongs in the first step, ahead of authentication, and authentication comes before any join or start. Aiko can trace her code against the list, moving setup earlier so that the button's join call happens only at step three, using credentials that match the person's role.